Priya has inherited a mid-sized web application and has just started using Claude Code on it. She knows the tool can be extended in several ways but cannot tell which extensions would suit this particular project.

The `claude-automation-recommender` skill was written for her question. It belongs to the claude-code-setup plugin in Anthropic's GitHub repository anthropics/claude-plugins-official. The skill analyzes a codebase and recommends Claude Code automations tailored to it, across five types: hooks, subagents, skills, plugins and MCP servers (external tool integrations such as databases, APIs, browsers and docs). Its frontmatter names four tools:

```
name: claude-automation-recommender
tools: Read, Glob, Grep, Bash
```

The plugin's README gives Priya a prompt she can type as written: "recommend automations for this project".